# Design note: Claude Code aliases across providers and Claude apps gateway

**Context.** Our engineers reach Claude Code through the Anthropic API, Microsoft Foundry and Claude apps gateway. We want onboarding instructions built on aliases, the short model names that omit version numbers, and need to know where they diverge.

**`opus` and `sonnet`.** These give Opus 5.6 and Sonnet 5.6 on the Anthropic API, Claude Platform on AWS, Claude Models on Google Cloud (Anthropic managed), Amazon Bedrock, Google Cloud's Agent Platform and Microsoft Foundry. On Claude apps gateway, the gateway sets both. Those two models should be used with Claude Code v2.1.354 or later, so onboarding includes `claude update`.

**`opusplan`.** This special mode uses `opus` during plan mode and then switches to `sonnet` for execution. We offer it to engineers who plan before editing.

**`haiku`.** The Anthropic API gives Haiku 5.5. Claude Platform on AWS, Claude Models on Google Cloud (Anthropic managed), Amazon Bedrock, Google Cloud's Agent Platform and Microsoft Foundry give Haiku 4.5. A Claude apps gateway session gets Haiku 4.5 when the gateway offers it, and otherwise, on v2.1.354 or later, the newest Haiku that the gateway offers.

**`fable`.** `/model fable` or `claude --model fable` selects Fable 5.2, which requires v2.1.321 or later. In gateway sessions the alias gives Fable 5.

**Decision.** Onboarding states the Haiku version for each provider, and it tells gateway users who want Fable 5.2 to run `/model claude-fable-5-2`.